An attorney plans to sort and filter a review workbook, read long clauses in full and pass the file to colleagues who did not set up the review. Three prohibitions in the Excel Output Spec of the tabular-review skill (corporate-legal plugin, Anthropic's anthropics/claude-for-legal repository) serve those uses.

First, Claude is told not to truncate quotes to fit a cell. It should wrap the text or put the full quote in the cell comment. Second, it is told not to merge cells in the data region, because lawyers will sort and filter. Third, it is told not to write the table without the `_schema` sheet, which holds the column definitions, and the `_summary` sheet, which holds counts and reminders. The spec says this self-documentation is what makes the file trustworthy.